"Who spent this?" asks the operations lead at a wedding-planning company, pointing at report rows where the project is blank. The developer who built the per-event cost view suspects a bug in his query.

The query is fine. When the usage and cost analytics API (beta, header `analytics-usage-cost-2026-08-24`) reports by project with `group_by[]=claude_project_id`, usage that's assigned to a project at the moment it occurs stays in that project. Some usage has no project at that moment:

- Usage in certain sessions, for example a Cowork session started on claude.ai, or a chat in Chat and Cowork unified, which brings Cowork's features into claude.ai chat.
- Usage from before a session was added to a project.

Such usage stays in the rows with no project unless it's from before December 15, 2026 (UTC). His view should show those rows as their own "unassigned" line.